A craft brewery's ordering portal has agent guides for keg deposits, distributor invoices and seasonal menus, some with helper scripts. The developer has been gluing all of them into one giant prompt and would prefer that the agent open a guide only when a job calls for it.

Repository skills in Claude Managed Agents work that way. When a session in a cloud sandbox mounts a repository with the `github_repository` resource, the root `.claude/skills` directory is scanned at session start. The agent sees each discovered skill's name, description and sandbox path. When a task matches, it reads that skill's `SKILL.md` along with any scripts or resources the skill ships.

Each guide becomes `.claude/skills/<skill-name>/SKILL.md`, written in the same format as uploaded custom skills. These files act as agent instructions and load without review, so the brewery mounts only a repository it trusts.